**My retry came back with the fallback credit "not applied". How do I tell which parts of my request broke it?**

Check `usage.fallback_credit.status` in the beta Messages API (`POST /v1/messages`) response. When its `type` is `not_applied` and its `reason` is `variant_fields_present`, it includes `remove_to_redeem`, an array of request fields to strip before retrying so that the retry can redeem the `fallback_credit_token`.

For that reason the array is always there, never null and never empty. With any other reason, such as `expired` or `body_mismatch`, the field is absent, so code should not expect it. The names it lists come only from your own request, and the API names them only after the sealed variant hash has matched.